A board member at a scholarship foundation asked the new Claude admin which security certifications Anthropic holds and whether the board could see the paperwork for themselves.

Anthropic holds three certifications that the admin can name exactly: SOC 2 Type II, ISO 27001:2022 and ISO/IEC 42001:2023, the last of which covers AI management. The certifications are the same for Claude Team and Enterprise plans, so the answer does not change with the foundation's plan. The reports and certificates are available from the Anthropic Trust Center. Some are available only on request, so the admin may need to ask for a particular document before passing it to the board. The Trust Center is also the place to review Anthropic's security details more broadly.